A client written to parse plain server-sent events should not assume that format on every platform that streams Claude messages. Microsoft Foundry, the Claude API, Claude Platform on AWS, Amazon Bedrock, and both the Google managed and Anthropic managed Claude Models on Google Cloud offer streaming at stable status. One further option is equally stable yet does not stream plain server-sent events, and that is Amazon Bedrock's `bedrock-runtime` endpoint.